Reviewing a pull request for a climbing gym chain's route-setting agent, a senior developer sees a single changed line that moves the server to a different way of reaching the model. Everything else in the configuration is untouched, including `inference.model_fallback`. She blocks the merge.

The change switches a self-hosted Claude Managed Agents server to the `gateway` provider, and `gateway` doesn't accept every setting that other providers do. `inference.model_fallback` is one that it rejects. With such a setting still present, the server won't start.

She asks for two steps in order. First, remove `inference.model_fallback` along with any other setting that `gateway` doesn't accept, since it's only one example. Second, switch the provider. If the goal is to turn off streaming, setting `inference.gateway.streaming` to `false` and applying the change comes after both.